A project that already describes its tool inputs in raw JSON Schema can still use the beta tool runner in Anthropic's SDKs. The belief that the runner demands Zod or Pydantic is a misconception. Outside TypeScript and Python, tools for Claude are declared with ordinary structs, maps or classes. Within those two languages, the entry points that take a raw schema are `betaTool()` for TypeScript and `@beta_tool` for Python.